**I already use Claude Code daily. Which kinds of work are worth sending to the web version?**

Anthropic positions the web interface, Claude Code on the web (now called cloud sessions), as a complement to an existing Claude Code workflow. It says running tasks in the cloud is especially effective in three cases. The first is answering questions about how projects work and how repositories are mapped. The second is bugfixes and routine, well-defined tasks. The third is backend changes, where Claude Code can use test-driven development to verify the changes it makes.